Authenticity is one of three assignment design principles in Claude Academy's Teaching AI Fluency course, alongside iteration and pedagogical transparency. It means creating assignments that mirror real-world AI collaboration. In practice, the educator models the assignment on how AI collaboration happens in their own field and builds in genuine problems where partnership with AI adds value.